So that nothing remains ambiguous when design work starts, Anthropic's Feature Development Plugin pauses partway through its `/feature-dev` workflow. Every open question is gathered into one organized list, and the workflow does not move on until the user has replied. The README of the plugin marks this stop as critical. It is Phase 3, Clarifying Questions, which comes directly before Phase 4, Architecture Design.